Say you want an observability platform to get Claude API spans from two particular workspaces, with metadata alone. In the Claude Console form for the OpenTelemetry destination (the setting that routes spans to that platform), choose **Selected** for the workspace scope; the alternatives are **All** and **All except**. Then choose **Metadata only** in the **Traces** section, where the other option is **Full content**. The first choice is made in the **Workspaces** field and the second in the **Span content** field.